`POST /v1/organizations/telemetry_destinations/{destination_id}/test`, the Claude API's beta call for sending a test span to a registered OpenTelemetry destination, comes with a pacing rule. Callers should wait 10 seconds between tests of one destination. When a request arrives sooner than that, the API may answer it with status 429.